Opening an issue, sending a pull request or joining a discussion in the Model Context Protocol (MCP) project involves no waiting period. A person who contributes holds a role on the project's ladder right away, and those three activities are the privileges that come with it. SEP-2148, "MCP Contributor Ladder", created on 2026-01-15, calls this immediately available role Contributor.